A new developer, Wen, is learning how an AI model gets code executed. He assumes that he must tell it exactly which function to run every time, or that his app must make the selection for it.

With tools, the model-controlled primitive of MCP (Model Context Protocol), neither step is needed. Suppose Wen asks Claude to calculate the square root of 3 using JavaScript. Claude recognizes that the request needs code execution and decides on its own to use a JavaScript execution tool to provide the answer. Neither the application nor the user prompts it to pick that tool. This is what "model-controlled" means in practice: Wen states the task, and the choice of tool belongs entirely to Claude.